**I counted five tools on the Hubstaff MCP server for Claude, with three of them about endpoints. Have I got that right?**

That count is correct. The Hubstaff listing in the Claude marketplace names five tools for the Hubstaff MCP server:

- call_endpoint
- describe_endpoint
- list_endpoints
- list_organizations
- record_feedback

Three of the names refer to endpoints: call_endpoint, describe_endpoint and list_endpoints. The remaining two are list_organizations and record_feedback. These five make up the tool list of a server that, according to the listing, enables AI tools to understand and work with workforce data in real time.